"Where did this enrollment number come from, and is it final?" asks the finance lead at a small device startup, reading a draft protocol before costing the study.

The draft was produced with the clinical-trial-protocol skill from Anthropic's life-sciences marketplace, and Section 9.2 answers both parts. The skill tells Claude to justify the sample size assumptions by citing similar trials with their NCT numbers, and to name the software used for the calculation, such as nQuery, PASS, R or SAS PROC POWER. That shows where the number came from.

The number is not final. The skill also tells Claude to include this disclaimer: "Sample size calculations are preliminary and subject to biostatistician review and validation prior to study initiation. Final sample size may be adjusted based on updated assumptions or regulatory feedback." The finance lead should treat the enrollment figure as one that may change.